To speed up a backfill of employees' Claude course history, a developer at a shipping startup launches ten parallel workers. The job starts failing with 429 responses, although the company's other administrative scripts make few calls.

The Admin API endpoint for Claude Academy enrollments, `GET /v1/organizations/academy/enrollments`, has a rate limit of its own besides the Admin API's rate limit. A 429 means the organization sent too many requests, and light use of other Admin API calls doesn't rule it out.

The response's `retry-after` header gives a number of seconds. The job should wait that long, try the request again, and send one request at a time, so the ten workers become a single loop. Raising `limit`, the page size, from its default of 20 toward the maximum of 1,000 cuts the number of requests that the backfill needs.